**`pip install` in a Claude Desktop on 3P task: proxied or not? We have Mac, Windows, and Linux machines.**

That depends on the platform. Commands such as `pip`, `curl`, and `npm` that the agent runs in a task execute in the sandboxed shell, an isolated environment. On macOS and Windows, those commands follow the pinned key (`egressProxyUrl` or `egressProxyPacUrl`, Claude Desktop 1.44121.1 or later) if one is set, and otherwise the OS proxy settings. A pinned PAC script is evaluated per request inside the sandbox. The shell skips SOCKS proxies, and on Windows without a pinned key it follows only the user's own proxy settings. On Linux, sandboxed shell commands use no proxy and connect directly.